A data engineer at a retail chain runs a four-group market analysis and assumes all four requests go out together. Reading the call, she finds no number saying how many run at once.

The answer lies in a default argument. In the Claude Cookbook notebook "Basic workflows" (December 19, 2024, Python sample code, not production code), the stakeholder example calls `parallel()` with only a prompt and the `stakeholders` list, leaving out `n_workers`. That parameter sets the number of worker threads in a `ThreadPoolExecutor`, and its default is 3. The four inputs therefore share three workers.

```python
def parallel(prompt: str, inputs: list[str], n_workers: int = 3) -> list[str]:
    with ThreadPoolExecutor(max_workers=n_workers) as executor:
        futures = [executor.submit(llm_call, f"{prompt}\nInput: {x}") for x in inputs]
        return [f.result() for f in futures]
```

Here `llm_call` is the model-calling helper imported from the notebook's `util` module. To give each group its own worker, she can call `parallel(prompt, stakeholders, n_workers=4)`.